Claude Platform responses sometimes stop mid-answer or carry no answer, while looking normal in every other respect. The two outcomes share a cause and differ in timing: a decline before output begins yields nothing, and a decline during output yields a fragment. Both timings are possible, and checking covers responses as well as requests. The checks responsible are safety classifiers, and the response left after one declines is a refusal.